# Decision guide: what to type after `/code-review ultra`

Claude Code's ultrareview (research preview, claude.ai account required) reviews code in a cloud sandbox. The text after the command determines what it examines, so match the argument to your goal.

**You want your current branch reviewed and want Claude to know your focus.** Describe the work in several words:

```text
/code-review ultra check my auth changes
```

The scope is unchanged from a run with no argument: the whole current branch is reviewed. Your words become a note, which appears in the launch dialog and which Claude relates the findings to once they arrive.

**You want to give a one-word hint.** Lengthen it first. A single word is always read as a branch name or PR reference. Text qualifies as a note only if it is longer than one word and is not a branch name or PR reference. A misspelled branch name therefore produces an error that suggests the closest branch rather than a launch with a note.

**You want to review a pull request on `github.com`.** Pass the number, as in `/code-review ultra 1234`. Combining a PR reference with other words, as in `check PR 123 again`, starts no review. Claude Code asks you to pick: rerun with the PR number alone for that PR, or remove the reference to review your current branch.

**Your repository is too large to bundle.** A branch review bundles the repository state and uploads it. When the repository is too big for that, Claude Code prompts you to use PR mode. For a `github.com` repository, push your branch, open a draft PR, and run `/code-review ultra <PR-number>`.